# Archive, delete, remove, disable: the four verbs of `terraform destroy` for Anthropic organization resources

Destroying a resource from the Anthropic Terraform provider doesn't always delete it. The organization resources sort into four outcomes.

| Outcome | Resource | Detail |
| --- | --- | --- |
| Permanent archive | `anthropic_workspace` | Its Developer API keys are archived with it. |
| Permanent archive | `anthropic_service_account` | Its service account keys are archived with it. |
| Permanent archive | `anthropic_federation_issuer`, `anthropic_federation_rule` | The issuer or rule is archived. |
| Delete | `anthropic_telemetry_destination` | The OpenTelemetry destination is deleted. |
| Delete | `anthropic_external_key` | The key configuration is deleted, conditionally. |
| Remove | `anthropic_workspace_member` | The user leaves the workspace. |
| Remove | `anthropic_workspace_service_account` | The service account leaves the workspace. |
| Disable | `anthropic_federation_rule_workspace` | The rule is turned off in that workspace. |

Three rows have exceptions:

- In the default workspace, destroying `anthropic_workspace_service_account` doesn't take the account out. It only returns the account's role to `workspace_user`.
- A federation rule with `applies_to_all_workspaces` set to `true` stays enabled in the workspace after its `anthropic_federation_rule_workspace` is destroyed.
- An external key's configuration can be deleted only when no workspace uses the key, and archived workspaces count. Attaching a key to a workspace is one-way. To take the key out of Terraform's management, write a `removed` block containing `lifecycle { destroy = false }`.

One setting overrides the whole table. Some resources carry deletion protection, which starts out enabled. As long as it stays on, `terraform destroy` ends in an error and the listed outcome doesn't happen.